**Adding your own labels to exported telemetry**

An organization that wants to see what Claude Desktop on third-party (3P) costs per client, or per any other label it defines, needs that label in its OpenTelemetry export. The feature for this is tags, which the administrator defines and users then fill in. Extra attributes can also come from configuration instead of from users. In that case the administrator sets them in the `otlpResourceAttributes` key.